A team's bill can show more than seat costs when members use Claude past the limits of their seats. Charges of this kind may appear on the condition that one setting is turned on for the organization. On a Claude Team plan that setting is usage credits, and enabling it is what allows usage beyond seat limits to be billed.